**Q: We put our Agent SDK app in a container. For a high-security environment, is that one measure all there is?**

A container is a single layer, and high-security environments gain more protection from stacking several. The approach is called defense in depth. For Claude Code and Agent SDK deployments, the layers you can combine include container isolation, restrictions on network access, controls over the filesystem, and a proxy that validates requests. No fixed recipe applies to everyone. Which controls you pair with your container should follow from your threat model and from your operational requirements.